A developer signs up for her company's internal build competition and has an idea for an agent, but she guesses it needs days of work and the event is short. Brex has a comparable case. During a Brex company hackathon, Hércules Gimenes, Software Engineering Lead on the Product AI team, built a sophisticated submission agent in just a few hours. He did it with the headless mode of Claude Code, Anthropic's agentic coding solution. Anthropic's October 2025 article on Brex says that such work would typically take days of development, and it lists the project among the surprising use cases that emerged as teams across Brex adopted Claude Code.